Many chat interfaces open with a greeting shown as if the assistant spoke first. If that greeting is copied to the top of the `messages` array as an `assistant` entry, the request breaks a rule of the Claude Messages API. Whatever follows later in the conversation history, the entry in the opening position has to be a message whose `role` is `user`.